**Q: I'm brand new to Claude Code plugins and want to make my own slash command. Which part of plugin-dev helps, and what will it teach me?**

Use the command-development skill in Anthropic's plugin-dev toolkit. Its purpose is creating slash commands, defining command arguments and organizing a plugin's commands. It explains how a slash command is structured in markdown format, and it covers three YAML frontmatter fields: `description`, `argument-hint` and `allowed-tools`. You will also find material on dynamic arguments and file references, on executing bash to supply context, and on command organization and namespacing. Best practices for command development are part of the skill too.